# XML Tags and Role Prompting Compared

Anthropic's article "Best practices for prompt engineering for 2026" (November 10, 2025) groups two techniques that were popular with earlier AI models and are, in its words, "less necessary with models like Claude." Both still turn up in older documentation, and both can be useful in specific situations.

| | XML tags | Role prompting |
|---|---|---|
| What it is | Tags that add structure to a prompt, especially around large amounts of data | An expert persona or perspective defined in the query |
| Article's example | `<athlete_information>` wrapped around height, weight, goal and dietary restrictions | "You are a financial advisor. Analyze this investment portfolio..." |
| Why it matters less | Modern models are better at understanding structure without tags | Modern models are sophisticated enough that heavy-handed roles are often unnecessary |
| When it might still help | Extremely complex prompts mixing multiple content types; a need for absolute certainty about content boundaries; older model versions | Consistent tone across many outputs; an application that requires a specific persona; domain expertise framing for complex topics |
| Suggested alternative | Clear headings, whitespace and explicit language | An explicit statement of the perspective wanted |

The alternatives come with sample wording. In place of tags, a phrase such as "Using the athlete information below..." together with headings and whitespace works just as well for most use cases, with less overhead. In place of a role, the article finds it often more effective to write "Analyze this investment portfolio, focusing on risk tolerance and long-term growth potential."

Role prompting also carries a warning, because overly specific roles can limit the AI's helpfulness. "You are a helpful assistant" is often better than "You are a world-renowned expert who only speaks in technical jargon and never makes mistakes."